The PandaDoc plugin in the Claude marketplace lists seven skills under "What's included":

- `pandadoc-contract-register`
- `pandadoc-documentation`
- `pandadoc-engagement-tracker`
- `pandadoc-followup-list`
- `pandadoc-html-design`
- `pandadoc-renewal-radar`
- `pandadoc-signing-velocity`

Every skill name begins with the prefix `pandadoc-`. The listing describes the plugin as a way to create documents such as proposals and contracts, send them for e-signature and track who has signed, from an AI assistant.